**Calling Validate Plugin Marketplace Repository with curl**

Validate Plugin Marketplace Repository, a Plugins API endpoint for Claude Enterprise organizations, takes a JSON body with `repository_url` and an optional `ref`. This curl request validates the tip of `main` in a public GitHub marketplace. `$ANTHROPIC_API_KEY` holds an Admin API key with the `read:plugins` or `write:plugins` scope.

```bash
curl https://api.anthropic.com/v1/organizations/plugin_marketplaces/validate_repository \
    -H 'Content-Type: application/json' \
    -H 'anthropic-version: 2026-10-21' \
    -H "Authorization: Bearer $ANTHROPIC_API_KEY" \
    -d '{
          "repository_url": "https://github.com/example-org/example-marketplace",
          "ref": "main"
        }'
```